**Q: Our Claude API response times jump around, and my teammate blames the network every time. What else could be involved?**

The network is one candidate among several. Latency, the delay between sending a prompt and getting the generated output back, can be affected by these factors in a large language model:

* the size of the model
* the capabilities of the hardware
* network conditions
* the complexity of the prompt
* the complexity of the generated response

Your teammate could be right on a given day, but the last two items deserve a look too. A request with an intricate prompt or an elaborate answer can show different latency from a simple one, even when network conditions are unchanged.